# Spot the mistake: four EFS key handoffs that need a correction

Each case involves a company on Claude Platform whose customer is creating its own encryption key for Enterprise Frontier Safeguards (EFS, in beta). A user profile ID identifies the customer.

**Case 1.** The company replaces the two IDs at the top of the `customer-key-setup.md` template and sends it.
*Correction:* The placeholders also occur in the AWS key policy, and every `<ORGANIZATION_UUID>` and `<USER_PROFILE_ID>` has to be replaced. A third edit is missing too, which is to say where the customer should send the key details.

**Case 2.** An AWS KMS customer limits the key to particular workspaces and keeps the guide's original condition.
*Correction:* The key must not be limited to specific workspaces, and the policy's `StringEquals` block is replaced with this one, IDs filled in:

```json
"StringEquals": {
  "kms:EncryptionContext:anthropic:org_uuid": ["<ORGANIZATION_UUID>"],
  "kms:EncryptionContext:anthropic:user_profile_id": ["<USER_PROFILE_ID>"]
}
```

The company needs the key's ARN in return.

**Case 3.** A Google Cloud KMS customer adds the organization label and sets `anthropic-efs-user-profile` to the profile ID in its original mixed case.
*Correction:* On Google Cloud the label's value is the user profile ID converted to lowercase. The customer returns the full resource name of the key.

**Case 4.** An Azure Key Vault customer lowercases the ID in the `anthropic-efs-user-profile` tag and sends only a key name.
*Correction:* The Azure tag, added along with the organization tag, preserves the capitals in the user profile ID. Three values come back: the vault URI, the key name and the tenant ID.